**How to rename a service account managed by the Anthropic Terraform provider**

An `anthropic_service_account` resource in the Anthropic Terraform provider (`anthropics/anthropic`) describes a service account, a named non-human identity in an Anthropic organization. Its `name` cannot be updated in place. Editing it makes Terraform replace the resource, which means destroying it and creating it again. Replacement is blocked by default, so a rename takes two separate applies.

1. Choose the new name. The `name` argument is the resource's one required argument, a String slug of lowercase letters, digits and hyphens. It has to be unique within the organization, since a duplicate returns 409.

2. Turn off the guard. The optional Boolean `deletion_protection` defaults to `true`, and in that state Terraform refuses to destroy or replace the service account. Set it to `false`, leave the name alone, and apply this change first:

```terraform
resource "anthropic_service_account" "example_service_account" {
  name                = "ci-deploy-bot"
  deletion_protection = false
}
```

3. Edit `name` and apply again. Terraform destroys and re-creates the resource. Destroying or replacing a service account archives it.

The same first apply, with `deletion_protection` set to `false`, is needed before destroying a service account outright.

Three read-only attributes record who acted on a service account. `created_by_actor_id` identifies the actor that created it, `updated_by_actor_id` the actor that last updated it, and `archived_by_actor_id` the actor that archived it. Each value is a tagged ID that begins with `user_` or `svac_`.